Her payment webhooks have always reached her laptop through ngrok, so a developer at a yoga studio franchise tried the same trick for the service that decides on staff requests to Claude. The tunnel URL opens in a browser, but Anthropic's calls never arrive.

Inference hooks, available only to Claude Enterprise organizations, do not support reverse-tunnel hosts. Anthropic's network policy blocks ngrok and similar tunnel services, so switching to another tunnel provider is not a way around it.

The AI security server, meaning the HTTPS service that returns allow or deny verdicts, should be hosted on a domain that the franchise controls. One setup is a TLS-terminating reverse proxy on a host under its control, serving `https://` on port 443, with the server behind it. An administrator then sets that URL as the endpoint and runs **Test connection**.